**What do I actually get from the scVI-Tools skill in Claude? Is it just a list of model names?**

You get three kinds of practical help for every scvi-tools model that the scVI-Tools skill bundle covers: step-by-step workflows, guidance on tuning parameters, and troubleshooting. That applies across the bundle's range, from scVI for batch integration and SCANVI for cell type annotation to PeakVI for chromatin accessibility and contrastiveVI for perturbation analysis. If you are integrating batches with scVI, for example, the skill has a workflow to follow, advice on adjusting that model's parameters, and troubleshooting help for when something goes wrong.